**Q: We run three organizations in our Claude for Government tenant. Can they all draw from one pot of credit, or could one of them be tied to two pots?**

Sharing works, splitting doesn't. In Claude for Government the pot is called a billing account, a funding pool holding a dollar balance of credit. Each organization is linked to exactly one billing account, so no organization draws from two. Several organizations may share the same billing account, though, so your three organizations can all be on one.

Sharing has a consequence: if a shared account runs out of balance, usage on self-managed seat tiers stops in every organization on it. Tenant administrators can set per-organization spend caps to limit how much any one organization draws from the shared account.